Demand swings, delayed lead times and capacity shocks are forms of real-world variability that a supply chain plan can run into. Stress-testing a plan against conditions such as these is a capability described on the Claude Marketplace, where it is claimed in the listing for Optilogic, a platform for supply chain design and decision intelligence.